**Alone, advised, or fanned out: matching the setup to the job**

An agent on Claude Managed Agents (beta, header `managed-agents-2026-04-01`) with the `multiagent_20261001` type can tackle work in several ways. That type and advisor models are unavailable on Amazon Bedrock.

*Is the job small?* Let the agent do it alone. A workflow run, a background program that runs many agents and merges their output, spends tokens for each agent in it. Say in the system prompt which tasks are too small for one, as a contract reviewer does by handling one or two contracts itself.

*Does the job have many similar pieces?* Name it in the system prompt as a case for a run, or ask for a run in the `user.message` that describes the work after you create the session. The agent still determines when a run begins. Managed Agents places no approval step in front of a run, so an instruction to outline the phases and wait for permission is unenforced.

*Is it one hard job that needs strategic input?* Give the primary thread an advisor, a model it can consult mid-turn for planning, clearing an obstacle, or a final review. The `advisor` setting stays disabled until you enable it with `type` and `model`, its only two fields. In the Python SDK:

```python
agent = client.beta.agents.create(
    name="Backend engineer",
    model="claude-sonnet-5",
    system="You implement backend features end to end. Consult the advisor before major backend design decisions.",
    multiagent={
        "type": "multiagent_20261001",
        "advisor": {"type": "enabled", "model": "claude-opus-5-6"},
    },
)
```

The three settings are independent, and this call touches only `advisor`. Both `subagents` and `workflows` remain at their enabled defaults, so the backend engineer can also delegate to inline agents (agents it defines itself) and start runs. To rule out both, set each of the two to `{"type": "disabled"}`.